A woodworking app turns cabinet drawings into cut lists, and for one design Claude keeps ordering an extra sheet of plywood. The developer has reworded the prompt five times by guesswork and still can't tell which instruction is being misread.

A thinking summary shows where the reasoning went. On the Messages API, Claude's reasoning comes back in thinking blocks ahead of the answer, with their text hidden by default. Adding `"display": "summarized"` to the `thinking` object fills each block's `thinking` field with a readable summary. In Python:

```python
response = client.messages.create(
    model="claude-opus-5-6",
    max_tokens=16000,
    thinking={"type": "adaptive", "display": "summarized"},
    messages=[{"role": "user", "content": prompt}],
)
```

What arrives is a summary, never the raw thinking. It serves for debugging the prompt, and the app could also show it to woodworkers who want to see how Claude reasoned. The cost is the same with or without it.